# Checklist: gaps that let requests slip past an Inference hooks policy

An AI security server for Inference hooks (Claude Enterprise organizations only) inspects the JSON frames Anthropic sends and answers with allow or deny. Review these four items before relying on its verdicts.

**1. Body limits reach the protocol maximum.** Anthropic sends the whole transcript without truncation, and a body may be up to 64 MiB, although the model's context window usually keeps it below about 10 MB. Confirm that no layer still uses a small default, such as 100 kB for Express `express.json()` or 1 MB for nginx `client_max_body_size`. A refused body is a webhook failure, and with **Allow the request** failure handling the prompt goes to the model with no inspection.

**2. Document rules read three block types.** A rule limited to `attachment` blocks is incomplete, since `text` and `tool_result` blocks can carry document text as well. If Claude was given only a file path, the server sees only the text that tools returned from the file.

**3. Group rules allow for renames and duplicates.** Each object in `actor.groups` gives a group's `name`, and names are neither unique nor permanent. A rule matching `"Finance"` covers all groups with that name, and it no longer covers a group once that group is renamed. Check name-based rules whenever groups change.

**4. No critical decision rests on `source` alone.** `source.application` identifies the Claude product and `source.client` the kind of app. Both are advisory routing metadata and don't form a trust boundary. Their values can come from what the app reports about itself, which Anthropic doesn't verify. A rule that relaxes inspection solely because `source.client` is `"desktop"` depends on that unverified report.